A library-catalog chatbot runs in a container built on Python 3.9, and its continuous integration tests run on the same interpreter. The developer wants the 1.x release of the Claude client library and wonders whether the container can stay as it is.

It cannot. The `anthropic` Python SDK 1.x has a minimum Python version of 3.10, so a project with a 3.9 floor has to raise it as part of the upgrade from 0.x.

The old floor can be declared in several places. The developer searches for `requires-python`, `python_requires`, `python-version`, `py39` and `3.9` in dependency manifests, CI configuration, `tox.ini`, `noxfile.py`, `.python-version` and the `Dockerfile`. Each place that selects or permits Python 3.9 moves to 3.10 or later.